**Can I show off the stuff I build in Claude?**

*I've made a few artifacts I'm proud of, and a friend mentioned some kind of profile page. I'm on Pro. Is that a real thing, and do I have it?*

It's real, and it is one of the benefits of the Claude Pro plan. As a Pro subscriber you can create a Claude profile, choose a username, and add artifacts you've made to that profile. The Claude profile feature is in beta. There's also a regional exception: public profiles aren't available in all regions, so whether you can have a public one depends on where you are.